**Q: I'm writing a thin HTTP wrapper for removing Managed Agents sessions and want my function signature to cover everything. What headers does that call take, and are any mandatory?**

The Claude API's beta Delete Session endpoint (`DELETE /v1/sessions/{session_id}`) lists three headers, and each is marked optional:

- `anthropic-version`, a string
- `anthropic-beta`, an array of `AnthropicBeta` values
- `anthropic-workspace-id`, a string

Note the type difference when you model them: only `anthropic-beta` is a list. Authentication is separate from these three. Anthropic's example for the Claude API passes `Authorization: Bearer $ANTHROPIC_API_KEY`, and it also sets `anthropic-version: 2026-10-21` and `anthropic-beta: managed-agents-2026-04-01`. The Claude Platform on AWS example additionally fills in `anthropic-workspace-id`.